An esports organizer's scheduling app has two complaints on file. A bracket was left half-built after a staff member shelved its job, and a status board never updated after another job was thrown away. Both calls had returned successfully.

Each job was a Claude Managed Agents (beta) session with a workflow run still open, which is possible even when the session is `idle`. Success has side effects in that state. An archive that goes through ends the run. A delete that goes through is followed by no `workflow_run` event reporting that the session's runs ended, so a listener waiting for one hears nothing. Either call might instead have returned a 400 error.

To avoid these outcomes, the app should send a `user.message` asking the agent to stop its runs, or wait for each run to end, and then archive or delete the `idle` session.